The `id` field in the response of Delete External Key, the Claude API endpoint that deletes an external key config, is deprecated. It is a string containing the ID of the deleted External Key. Use `external_key_id` in its place. No information is lost by switching, because `id` always has the same value as `external_key_id`.